**Using `first_id` and `last_id` as cursors**

`last_id` and `first_id` are fields in the response of the Claude API's List Message Batches endpoint (`GET /v1/messages/batches`, beta reference). `last_id` holds the last ID in the `data` array, and passing it as the `after_id` query parameter fetches the next page. `first_id` holds the first ID in `data`, and passing it as `before_id` fetches the previous page. Below, `$LAST_ID` is the `last_id` of an earlier response.

```bash
curl "https://api.anthropic.com/v1/messages/batches?after_id=$LAST_ID" \
    -H 'anthropic-version: 2026-10-21' \
    -H "Authorization: Bearer $ANTHROPIC_API_KEY"
```